**I need a rough budget. How much more did each question cost once Claude had the Cookbook's zoom tool?**

The Claude Cookbook zoom tool lets Claude request magnified crops of an image, and its cost was measured on Chartography, Surge AI's chart-reading benchmark. Mean cost per question at public API prices was:

| Model | Without zoom tool | With zoom tool |
|---|---|---|
| `claude-fable-5` | 0.08 | 0.95 |
| `claude-sonnet-5` | 0.02 | 0.64 |

The figures came from a 30-question usage sample on 2026-07-19 and exclude the model judge that graded answers. `claude-sonnet-5` was at its introductory price. Zoom runs used prompt caching, and no-tool runs were single uncached calls. The increase comes from each zoom call re-sending the conversation plus a magnified crop.